**Evaluating an open pull request right away**

After updated approval rules merge into the default branch, a pull request that is already open keeps its earlier result until Claude Approvals evaluates it again. There is no need to wait for that to happen: a comment on the pull request triggers an evaluation now. Shortly after the merge, the older policy file may still be the one read for a few minutes. The comment to post is:

```text
@claude approvals rerun
```